To reproduce a formatting bug, an engineer on an invoice-extraction product copies a customer's request, payment marking included, and prepares to run it fifty times against a new prompt. Nothing in the API would stop her.

The customer pays through Linked billing, a beta feature of Claude Platform OAuth, and its rule is that you bill a customer only for usage they direct you to make: Claude usage that the customer and their users cause in your product. Your own usage, such as testing, evaluations, or work for other customers, must not be billed to them. The Claude API can't check this, so the responsibility is yours. You accept the Linked Billing Beta Terms when you create the app.

The engineer should remove `billing_policy` from the copied body or change it so that her company pays:

```json
{
  "billing_policy": { "bill_to": "self" }
}
```